**Q: I heard Claude Code can now hand you something shareable at the end instead of just terminal output. When did that happen, and is it a finished feature?**

Anthropic announced it on June 18, 2026, under the heading "Claude Code can turn its work into shareable artifacts," and labeled it a beta. An artifact, in this sense, is a live web page that captures what a Claude Code session has done, such as a pull request walkthrough or a dashboard, and it keeps updating as the work moves on. As of that announcement the feature was in beta, for Team and Enterprise organizations.